**Q: I'm new to administering Claude Tag and a little nervous about wiring up Stripe. Is there a gentler way to start?**

A: Consider connecting Stripe's test mode first. That is a suggestion for admins setting up the Claude Tag Stripe connector, not a required step. In any case, the credential should be a Stripe restricted key with read-only resource permissions rather than your account's full secret key. Keep reach in mind too: the first credential you add for a service from the **Claude's connectors** tab is on in every workspace and channel as soon as you save it. After saving, check the result in a new thread, in a channel where the connector is on, with `@Claude what can you access from this channel?`.